**Design note: what absence means in MCP compliance activities**

A program that consumes the Compliance API feed (`GET /v1/compliance/activities`) has to interpret missing data in MCP activities carefully, because fields and whole events are omitted under defined conditions.

*Authentication method.* On `mcp_server_created`, which records an MCP server being added to the organization, `auth_method_type` shows how the connector authenticates: `no_auth`, `oauth`, `static_headers` or `unspecified`. It is filled in when the request declared it and absent otherwise. The consumer should keep a missing value distinct from `no_auth`, since absence reflects a request that made no declaration.

*Header count.* The same activity's `header_count` reports the number of request headers declared. It is present when the request declared an auth method or no auth, and absent otherwise, so the consumer should not replace a missing count with zero.

*Issuer.* The activity `mcp_server_managed_auth_issuer_registered` records an administrator asking an MCP server's authorization server to trust an identity issuer for enterprise managed authorization (auto-connect). Its `identity_assertion_issuer` names that issuer: Claude's issuer for the organization in "claude" mode, or the issuer of the organization's identity provider in "sso" mode. The field can be relied on whenever `outcome` is "success". For other outcomes it appears only when the request may have reached the authorization server.

*Token exchanges.* The activity `mcp_server_managed_auth_token_exchanged` reports how users' attempts to get an MCP access token through auto-connect turned out. Counting its failure events may understate the attempts, because repeated failures with the same cause may be reported once until the cause changes. Requests refused before an exchange is attempted produce no event, except the "connector_scope_not_granted" and "identity_assertion_refused" failures.